**`context.callAgent`**

`context.callAgent<T>(options)` lets a listener, an event-driven TypeScript script in the email-agent demo of Anthropic's claude-agent-sdk-demos repository, send a prompt to a subagent and receive a structured response as `Promise<T>`. The argument has the type `SubagentOptions`. Its `prompt` is a string, and its `schema` is a JSON Schema with `type: "object"`, `properties` and an optional `required` array.

```typescript
export interface SubagentOptions<T = any> {
  prompt: string;
  schema: {
    type: "object";
    properties: Record<string, any>;
    required?: string[];
  };
  model?: "opus" | "sonnet" | "haiku";
}
```